# Timeline: one exchange through the Claude Code iMessage plugin

This sequence follows a user who has just launched Claude Code with the iMessage plugin on a Mac and sends a first message containing two photos.

**At boot.** The plugin sets its watermark, the row ID above which a message counts as new, to `MAX(ROWID)` in the Messages database `chat.db`. Earlier messages sit at or below that mark, so they are not replayed when the server restarts.

**The user texts themselves.** The message can come from any device. Self-chat always bypasses access control, so it reaches the assistant immediately.

**The poll finds it.** The plugin checks `chat.db` once a second for `ROWID > watermark`.

**The photos are surfaced.** Since `chat.db` records attachments by absolute filesystem path, both images are given to the assistant as local paths, `image_path` and `image_path_2`, which it can `Read`.

**The assistant answers.** It calls the `reply` tool with `chat_id` and `text`, optionally adding `files` as absolute paths. The text is auto-chunked, and any files follow it as separate messages.

**macOS asks for permission.** The first outbound reply triggers an Automation prompt, "Terminal wants to control Messages", and the user clicks OK.

**The message goes out.** The plugin runs `osascript` with `tell application "Messages" to send …`. Text and chat GUID travel through argv, which avoids escaping problems. By default the message ends with `\nSent by Claude`, a signature that is switched off by setting the environment variable `IMESSAGE_APPEND_SIGNATURE` to `false`.